Test users are the only people who can sign in to a newly registered app for signing in with Claude (beta), because a new app starts in testing. Opening the app to other people takes one action from each side: the developer publishes the app, and Anthropic reviews it.